**Q: Once an MCP extension is promoted into the core spec, I can drop its identifier from my client immediately, correct?**

Not if the client still supports older revisions. SEP-3392 (Extension Lifecycle, created 2026-09-25) calls the Model Context Protocol revision that first includes the feature R. Protocol revisions are negotiated per request, so your client has no way to know beforehand whether a given server supports R. A client that still supports revisions earlier than R SHOULD keep advertising the identifier, which lets a pre-R server fall back to the extension behavior. The same client then works with servers on both sides of R.

When both peers are on R or later, the feature is core behavior and needs no negotiation. Stop advertising once you support no revision earlier than R.